**I'm new to evaluating AI tools, and our IT team and Controller will have plenty of questions. A colleague told me Anthropic's finance webinar on Claude Cowork deals with that side too. Was she right?**

She was. Anthropic's on-demand webinar "How finance teams use Claude Cowork" lists, among the things viewers will learn, practical answers on data handling, controls and audit trail. It also takes up the rollout questions that Anthropic expects a company's IT team and Controller to raise about Claude Cowork. The webinar's description says the session answers questions on what it looks like to actually roll Cowork out, in addition to showing how finance teams use it.